**Given a single Files API ID, can I check whether it's an image or a PDF without looping over everything I've uploaded to Claude? Python SDK.**

Yes. `client.files.retrieve_metadata(...)` takes one file ID and returns that file's metadata, including `filename` and `mime_type`.

```python
file_info = client.files.retrieve_metadata("file_011CNha8iCJcU1wXNR6q4V8w")
print(f"Filename: {file_info.filename}")
print(f"MIME type: {file_info.mime_type}")
```

The MIME type is useful when you build a Messages API request, because the content block type depends on the file: an image goes in an `"image"` block, and a PDF or text document goes in a `"document"` block. The call lives on `client.files`, which needs Claude Python SDK 0.124.0 or later and takes no beta header now that the Files API is out of beta.